Archived memory stores in Claude Managed Agents (public beta) remain open to four kinds of API action. Their memories, the text files they hold, can be read. Those memories can be deleted. Past memory versions, the immutable snapshots of each change, can be redacted. The whole store can be deleted as well. What archiving blocks is attaching the store to new sessions, updating it, and creating or updating its memories, with no unarchive available.